**Which beta header turns on Claude's cache diagnostics? And our production traffic goes through Microsoft Foundry, so will it work there?**

There's no beta header. Cache diagnostics are generally available on the first-party Claude API, and you opt in with the `diagnostics` object.

Foundry is unconfirmed: the feature's docs page doesn't list it, so support hasn't been verified either way. Test it on Foundry before your application relies on it. Claude Platform on AWS is in the same position and needs the same test. Amazon Bedrock and Google Cloud Vertex AI are settled, and neither supports cache diagnostics.